A lawyer handling several clients in Anthropic's corporate-legal plugin (claude-for-legal repository) can see every matter in one table, with six columns: Slug, Client, Matter type, Status, Opened and Active. Whichever matter is in use carries a `*`, and closed matters found in `_archived/*` are grouped beneath their own "Archived" heading when there are any. Status values come from the front-matter or opening lines of each file matching `matters/*/matter.md`. The command that produces this overview is the `list` subcommand of the matter-workspace skill:

```
/corporate-legal:matter-workspace list
```